`include_archived` is an optional boolean query parameter of the List Workspaces endpoint (`GET /v1/organizations/workspaces`) in the Claude API's beta organization API. It controls whether Workspaces that have been archived appear in the response. Its default is `false`, so a request that omits it returns no archived Workspaces. Passing `true` adds them to the results.

```bash
curl "https://api.anthropic.com/v1/organizations/workspaces?include_archived=true" \
    -H 'anthropic-version: 2026-10-21' \
    -H "Authorization: Bearer $ANTHROPIC_API_KEY"
```